**Worked example: a first quick setup of employment-legal**

An employment lawyer installs the `employment-legal` plugin from Anthropic's anthropics/claude-for-legal repository and runs `/employment-legal:cold-start-interview` from a project folder. The steps below follow the skill's instructions to Claude.

The skill reads the plugin's config CLAUDE.md and finds none, so the interview starts. A file containing `<!-- SETUP PAUSED AT: -->` would have produced an offer to resume from that section. A file with `[PLACEHOLDER]` markers and no pause comment would have produced a choice between starting fresh and resuming at the placeholders, and a populated file would have skipped setup unless `--redo` was given.

An earlier legal plugin already wrote `~/.claude/plugins/config/claude-for-legal/company-profile.md`, so she confirms a one-line summary and the company questions are skipped. Without that file, the skill would ask them and save the profile from `references/company-profile-template.md` for the other legal plugins to read.

Her working directory is a project and not her home directory, so she gets a single warning that the plugin may be project-scoped and able to read only files in that folder. She can continue and move her files in, or pause to reinstall user-scoped as QUICKSTART.md describes. She continues. In the home directory this check is skipped silently.

She picks the quick path, described as 2 minutes, which asks only Part 0 (role, practice setting, integrations) and the jurisdictional footprint. One connector answers an MCP tool call and earns ✓. Another is only declared in `.mcp.json`, so it is marked ⚪ with a one-line how-to, because a ✓ would mislead her into thinking it is wired up.

Everything else in her configuration gets `[DEFAULT]` markers, with working defaults for termination risk flags, severance posture and handbook policies.